**Which plan lets you automate Claude Tag bundles?**

An organization that wants its own systems to build Claude Tag bundles and attach them to Slack channels should check its plan first. That work is available on a Claude Enterprise plan. A bundle here means the collection of things Claude needs, credentials and domain rules among them. The interface for this automation is still in beta, and its name is the Claude Tag API.